Equity upside, hourly pay and a vesting schedule are the three things that have a dedicated calculation tool in Ravio's integration for Claude. The tools are named `calculate_equity_upside`, `calculate_hourly_pay` and `calculate_vesting_schedule`. All three belong to the Ravio MCP, the Claude marketplace listing that links Claude to Ravio's compensation benchmarks and requires an Admin, HR, Market Analyst, or Recruiter role on a paid Ravio plan.